At a laser-engraving gift shop, an agent nudges artwork into place with repeated key presses and then pauses while the job preview builds. The developer is writing input checks and needs the real bounds.

The Claude API's computer use toolset, `computer_toolset_20260801`, which Claude Opus 5.5 supports, has these numeric limits:

- `repeat` on `key` is optional, runs from 1 to 100, and defaults to 1.
- `duration` on `hold_key` is in seconds, up to 300.
- `duration` on `wait` is also in seconds, up to 300.

The `wait` member pauses before the next action, for example while an application loads. Pressing Tab four times uses this `key` input:

```json
{ "text": "Tab", "repeat": 4 }
```

A 150-press nudge exceeds the `repeat` limit for a single call, and an eight-minute preview is longer than one `wait` can cover, so each takes more than one call.